At a bike rental company, the website's help bot is live and tested. Amara, the iOS developer, has to get it into the phone app, and the app must react when a rider closes the chat or needs passing to support.

The partner-built Zoom plugin for Claude, kept in the GitHub repository anthropics/knowledge-work-plugins, handles this in two steps of its "Virtual Agent Campaign Web and Mobile Wrapper" use case. First, embed the same campaign URL in Android/iOS WebView containers. Second, inject bridge handlers for exit, common commands and `support_handoff`. Bridge handlers are what link the embedded web campaign to the native app.

This arrangement keeps the Zoom Virtual Agent web bot logic while giving the app native callbacks. For details, the use case points Amara to its iOS JS Bridge Patterns reference, and her Android colleague to Android JS Bridge Patterns.